Ingrid runs several clusters. On most, the Claude agent pods talk to Anthropic's public API, but on one the server they must reach sits at a private address on her network. She needs to describe each case to the installer.

In the `cma-sandboxes` Helm chart for Claude Managed Agents (CMA) self-hosted sandboxes on Kubernetes, the required setting `egress.cmaServer` says where the CMA server is. It takes exactly one of three forms:

- `public: true` for `api.anthropic.com`, or a custom base URL on a public address
- `pods`, giving the `namespace` and `matchLabels` of a server in this cluster
- `cidr` for a server on a private address outside the cluster, such as `10.20.0.5/32`

With `pods` or `cidr`, `port` is the server's port. Ingrid picks `public: true` for most clusters and `cidr` with `port` for the private one. Helm refuses a value that names no location or more than one.